**Q: My plan: turn on our own AWS key in Claude Enterprise over the weekend, see what changes, roll back Monday if people complain. Reasonable?**

There is no rollback, so that plan won't work. Adding a customer-managed encryption key (CMEK) to a Claude Enterprise organization can't be undone, and the AWS KMS key can't be removed or replaced afterward. It also applies to the whole organization and turns off or changes some features for every user.

Run the trial in a separate organization instead. Deleting the key is no way out either, because Anthropic can't recover the data that a deleted key protects.